An escape-room booking bot has just run its `check_slots` function and holds the answer, "Vault room free at 19:30." The developer learned function calling on another vendor's API and goes looking for a dedicated speaker label for function output.

The Claude API has no such label. It does not split tool use into special roles like `tool` or `function`, as some other APIs do. A tool's output goes back in a message with `"role": "user"`, as a `tool_result` block inside the content array:

```json
{
  "role": "user",
  "content": [
    {
      "type": "tool_result",
      "tool_use_id": "toolu_01",
      "content": "Vault room free at 19:30"
    }
  ]
}
```

The `tool_use_id` matches the `id` of the `tool_use` block in which Claude asked for the call. This user message must directly follow the assistant message that made the call, and any text in it must come after all the `tool_result` blocks.